Before recommending funding sources, a nonprofit's grant assistant scans hundreds of listings to find the few with open deadlines. All of that listing text lands in the main Claude API conversation, though only the shortlist matters afterward.

One self-contained step with bulky intermediate results suits a subagent, a separate model run that does the step and hands back its outcome. The scan happens there, optionally on a cheaper model, and the main conversation receives the shortlist without the hundreds of listings.

The handoff is wrong when the deciding model needs the intermediate context to judge well. If ranking the grants depends on fine wording in each listing, the shortlist alone may be too little. Multi-model setups and model choice trade cost against capability, so the developer runs the eval and reads pass rate together with cost per task before keeping the change.